A market research startup has an agent that compiles a competitor pricing report each week without supervision. The founder wants a spending limit and assumes that one number will cover the whole quarter.

The agent runs through a scheduled deployment in Claude Managed Agents (beta), which starts a session on each cron trigger. A deployment accepts an optional `budget` object when it is created or updated, in the same shape as a session budget:

```json
{
  "budget": {
    "type": "limit",
    "max_list_cost": {"amount": "2000", "currency": "USD"}
  }
}
```

The founder's assumption needs correcting. The deployment copies the cap onto each session it starts, so the budget bounds every run separately and is not a cumulative ceiling across runs. The amount is in cents, so `"2000"` allows up to about $20 USD on every run. Ten weekly reports could spend about $200 in total, and the cap should be sized for a single report.